Teachers using Nadia's lesson-planning app want a Stop button for the moments when Claude heads in the wrong direction. Her current button kills the whole process, which ends the running conversation along with the answer.

The Agent SDK has a method for this as part of streaming input, the mode that keeps one session open for several messages. Calling `interrupt()` stops the current response partway through and leaves the session open, so the teacher can redirect Claude with another message.

The call goes on the object that runs the session, and that object depends on the language:

* In TypeScript it is the `Query` object returned by `query()`, with an async generator passed as `prompt`.
* In Python it is the `ClaudeSDKClient`.

The stopped response ends with a result message whose `subtype` is `error_during_execution`.